**How to set up C# LSP in Claude Code**

C# LSP (csharp-lsp) adds C# code intelligence to Claude Code. It runs on csharp-ls, a Roslyn-based language server, which is a program that analyzes C# code and reports what it finds. Setup involves two installations, because the plugin and the server are installed separately.

**Step 1: Meet the prerequisite.** The plugin's listing in the Claude plugin marketplace requires .NET SDK 6.0 or later.

**Step 2: Install the plugin.** C# LSP is listed in the Claude plugin marketplace on claude.com.

**Step 3: Install the csharp-ls language server.** The listing offers two routes, and either one is enough. The first installs the server as a global tool through the `dotnet` command:

```
dotnet tool install --global csharp-ls
```

The second uses `brew`:

```
brew install csharp-ls
```

**Step 4: Open a C# project and start coding.** With both the plugin and the server in place, Claude Code provides the enhanced C# support automatically, according to the listing.

**What appears during work.** Three kinds of help arrive while code is being written: intelligent completions, inline diagnostics (problem reports shown in the code), and quick-fix suggestions.

The automatic support is described as following the installation of both pieces, so installing the plugin alone leaves setup unfinished until csharp-ls has also been installed.